# Reuse an old Entra app registration for the Claude API audience, or create a new one?

Two engineers were setting up Workload Identity Federation, in which an Azure workload trades a Microsoft Entra ID token for an Anthropic access token. Their first token request had failed with `AADSTS50001`.

**Priya:** That code is "resource not found in tenant" from a managed identity endpoint. The Entra token endpoint reports it as `AADSTS500011`. Entra issues tokens only for an audience that exists in the tenant as an app registration with a service principal, and we never registered one.

**Tomás:** We have an older registration. Can it serve as the audience?

**Priya:** It can, but it may emit v1.0 tokens. Anthropic's Entra setup assumes v2.0, and v1.0 claim names and values are different. On a new registration, this command sets the version and the identifier URI together:

```bash
az ad app update --id "$APP_ID" \
  --identifier-uris "api://$APP_ID" \
  --set api.requestedAccessTokenVersion=2
```

**Tomás:** I would rather name it `https://api.anthropic.com`, which is easier to recognize.

**Priya:** Most tenants cannot register that. An `https://` identifier URI has to be on a domain verified for our own tenant. The `api://<APP_ID>` form works everywhere.

**Tomás:** How do we learn which version we are getting?

**Priya:** Request a sample token from the platform's endpoint and decode the payload before we rely on the federation rule that matches its claims. A v2.0 token has `ver` set to `"2.0"` and `iss` set to `https://login.microsoftonline.com/<TENANT_ID>/v2.0`. Its `sub` and `oid` are identical, and it also carries `aud`, `tid`, `azp` and `exp`. If `ver` reads `1.0`, we follow the v1.0 instructions before continuing.